**Procurement, security and legal each write vendor memos differently at our company. Can Claude help us line them up?**

Share one custom skill among the three groups. In Claude Cowork, you can save a vendor review you've tuned as your own skill, for example `/vendor-risk`. That skill carries your team's risk tiers, your deal-breaker controls and your memo format. Once teammates have it, procurement, security and legal score every vendor the same way, and the approval chain reads a consistent memo no matter who ran the review. Note that `/vendor-risk` is a skill you create yourself, distinct from the `/vendor-review` skill in the Operations plugin.